A prompt cache on Claude Platform is tied to a single model and cannot be shared with another. This matters for fallback, where a refused request is retried on a different model. The cache built by the model that refused is unavailable to the fallback model, so the retry writes the conversation into the fallback model's own cache. Fallback credit softens the cost by billing the part that was already cached at the read price instead.